Suppose an agent runs on Claude Haiku 4.5 and its developer wants a Haiku model to supply the plan as well. With the advisor tool, in beta on the Claude API, putting Claude Haiku 4.5 in the advisor slot is not a supported pairing for any executor (the model performing the work), so the request would return a `400 invalid_request_error`. The only Haiku model that appears among supported advisors is Claude Haiku 5.5, ID `claude-haiku-5-5`. It is valid for a limited group of executors, and Claude Haiku 4.5 is in that group.